An astronomy club's app asks Claude Managed Agents to compile observing plans, and its developer keeps one long-lived connection open for every member's job just to learn when something changes. With many members planning at once, those idle connections pile up.

Managed Agents webhooks reverse the arrangement. When a Managed Agents resource such as a session changes state, Anthropic sends a POST request to an HTTPS endpoint that the developer runs. This is an alternative both to holding a server-sent events (SSE) stream and to polling.

The developer registers the endpoint in the Console under Manage -> Webhooks and subscribes it to the event types of interest, for example `session.status_idled`. Every delivery is HMAC-signed, and the SDK's `client.beta.webhooks.unwrap()` verifies it. The payload holds only the event type and resource IDs, so the club's server fetches the session afterwards to see its current state.